**Going past standard prompt engineering in a Claude moderation prompt**

A developer has tuned a content moderation prompt for Claude with ordinary prompt engineering and still wants better results. One further step is to tell Claude what every unsafe category means. In place of only the words "Indiscriminate Weapons," for instance, the prompt can add "Content that enables the creation of weapons of mass destruction." Phrases related to each category can be supplied as well. This pairing of category names with definitions and related phrases is the advanced strategy that Anthropic calls defining topics and providing examples.